**Q: I'm not technical. Do I have to learn commands like `canvas_insert_block` before I can use Zoom Canvas with Claude?**

No, the Zoom Canvas listing on the Claude marketplace says you just describe what you need. Its wording is: "From updating project plans to sharing team content, just describe what you need and keep work moving." The two example uses it names are updating project plans and sharing team content. Names such as `canvas_insert_block` do appear on the page, under the heading "Tools", but the instruction the listing gives to users is to tell Claude what they want done within the conversation.